**Self-test: five questions on running EFS from a Google Cloud project**

These questions cover Enterprise Frontier Safeguards (EFS, beta; Preview in Google Cloud's terms) for platforms that serve Claude to their own end customers on Claude Models on Google Cloud (Google managed).

**1. Your project is switched on in the Verification Portal. Is it enrolled?**
Not yet. Turning it on under **Programs**, **Enterprise Frontier Safeguards**, **Google Cloud projects** is the first of four steps. Next, your Anthropic account team has Google enroll the project. After that team confirms, you turn on `aiplatform.googleapis.com` and enable your models in Model Garden. Then you wait 15 minutes before sending requests. If the portal doesn't list the project, ask the account team.

**2. A request fails with `storage_not_approved`. What do you inspect?**
The end customer's user profile, despite the word "storage". Confirm that the request names an active profile. If the profile is new, allow a minute or more for it to reach Google Cloud.

**3. What produces a Safety Case, and where does it show up?**
Automated review finding possible misuse. The file appears in `gs://YOUR_BUCKET/review-cases/`, and no organization ID is part of that path.

**4. A case's `id` doesn't begin with `rvc_`. Is it malformed?**
No. On this platform the ID is a UUID without that prefix.

**5. Which API call submits your answer to a case?**
None, because the Safety Cases API isn't available here. Investigate the case, then save a response file in the same bucket at `gs://YOUR_BUCKET/review-responses/CASE_ID.json`, with the case's `id` as `CASE_ID`. You have 7 calendar days, after which Anthropic may take action.